A stop hook that runs the project's tests is the recommended companion to Claude Code's auto mode. The two divide the work. Auto mode, through its separate classifier model, watches what Claude is trying to do and guards intent before most actions. The stop hook comes in once Claude finishes and confirms that the code actually runs, which covers correctness.